Claude Opus 5 and its successor Claude Opus 5.5 were both run at `low` effort on Chartography, Surge AI's chart-reading benchmark, in Anthropic's implementation on Claude Managed Agents. The older model scored 49 at $0.16 USD a chart, and the newer one scored 68.7 at about $0.03 USD. Claude Fable 5.1 at `low` scored 62.5 for $0.15 USD, below Opus 5.5 and at a higher price. Costs assume routine use of the agent with a cached shared prompt, and run-to-run spreads reached 10 points.